**Worked Example: Matching a Task to the Slack Connector's Tools**

The Claude marketplace listing for the Slack connector says that it lets users share messages and create canvases directly in order to simplify collaboration and boost productivity. A hypothetical task shows how the connector's tools, the named operations that it offers to Claude, line up with that description. The pairings below follow from the tool names.

Suppose a user wants Claude to turn a Slack discussion about a team event into a canvas and then tell the team about it.

*Gathering the material.* The connector has three read tools apart from its search and canvas tools. The name `slack_read_channel` fits reading the channel where the event came up, `slack_read_thread` fits reading a thread on the subject, and `slack_read_user_profile` fits looking at the profile of a participant.

*Writing it up.* Three tools deal with canvases. Making a new one corresponds to `slack_create_canvas`. If the team already had a canvas for the event, `slack_read_canvas` would be the name that fits reading it, and `slack_update_canvas` the name that fits changing it.

*Telling the team.* The tool for sending messages is `slack_send_message`, which fits the final announcement.

This task draws on three groups of tools: three read tools, three canvas tools, and one sending tool. Creating the canvas and sending the message are the two actions that the listing connects with simpler collaboration and higher productivity.